**Q: How do I see which directory connectors my organization has blocked?**

The beta Claude API records these as Connector Request Blocks. A block on a directory connector means that members can no longer ask for it. Two `GET` endpoints read the blocks:

```
GET /v1/organizations/connector_request_blocks
GET /v1/organizations/connector_request_blocks/{directory_connector_id}
```

List Connector Request Blocks, the first path, returns the organization's blocks with the most recently set first. Get Connector Request Block, the second path, retrieves the organization's block for one directory connector, which you name by its `{directory_connector_id}`. Use the list for an overview and the single lookup when you already have a connector in mind.